`BetaManagedAgentsBedrockUserMCPElicitationResponseEvent` is an answer to an `agent.mcp_elicitation` event, as the service returns it from the beta Send Events endpoint for Claude Managed Agents sessions on Amazon Bedrock. The response to a send-events request holds this event for every answer, including one that the service did not apply. Seeing it in `data` therefore does not prove that the answer took effect. The session's event list is different: it holds only the answer that the service applied, which is the first one.